After a day of site visits, a construction project coordinator opened one busy channel and needed to know two things: what had been decided, and who had to do what next. Slack's Instant Summaries feature addresses that need. Anthropic's customer case study on Slack lists it among the Slack AI features that Claude models enhance. Slack's AI delivers prompt conversation summaries of channels and threads, and those summaries highlight key decisions and action items. They are also tailored to the user who receives them. For the coordinator, the summary of that channel, or of a single thread inside it, would bring forward the decisions and tasks she was looking for.